**Switching languages doesn't add the missing async features**

Would the TypeScript or Java program accept a second user message, or report interim output, where the sample Python async tool loop for the Claude Messages API doesn't? It wouldn't. Recovery from requests that still fail after SDK retries is also yours to write, and so is handling for programmatic tool calling, the MCP connector and server tools. The `thinking` parameter and `fallbacks` are absent too. All eight programs in the docs tutorial "Build an async tool loop" leave out what the Python sample leaves out.